Travelers using a command-line trip planner see a raw Python traceback whenever a streamed itinerary request to Claude fails. The author wants a separate, readable message for each kind of failure.

The Claude API Python SDK has exception classes for these cases. The `try` wraps the entire `with client.messages.stream(...)` block, and three handlers follow in this order: `anthropic.APIConnectionError` for a lost connection, where a retry fits; `anthropic.RateLimitError` for rate limiting, where the caller waits before retrying; and `anthropic.APIStatusError` for other API errors, which expose their code as `e.status_code`.

```python
try:
    with client.messages.stream(
        model="claude-opus-5-6",
        max_tokens=64000,
        messages=[{"role": "user", "content": "Plan three days in Lisbon"}]
    ) as stream:
        for text in stream.text_stream:
            print(text, end="", flush=True)
except anthropic.APIConnectionError:
    print("\nConnection lost. Please retry.")
except anthropic.RateLimitError:
    print("\nRate limited. Please wait and retry.")
except anthropic.APIStatusError as e:
    print(f"\nAPI error: {e.status_code}")
```